# Four mistaken beliefs about mounted files in Claude Managed Agents

Claude Managed Agents (beta) mounts Files API uploads into a session's sandbox through entries called resources. Each belief below sounds reasonable and is wrong.

**"Every resource needs a path."** The `mount_path` field is optional. Without it, the file lands at `/mnt/session/uploads/<file_id>`. Give the upload a descriptive name, such as `march_orders.csv` instead of `tmp1.csv`, so that the agent can work out what it contains.

**"Mounting one upload in many sessions eats my storage allowance."** Each mount does create a copy, and the copy gets its own new `file_id` (`fileId` in Java, `fileID` in PHP, `FileID` in C# and Go). These session copies are excluded from Files API storage limits, however.

**"I can attach as many files as I like."** The ceiling is 500 files per session. Below it, you write one entry per file, each pairing a `file_id` with its own `mount_path`, and nested locations are allowed:

```python
resources = [
    {"type": "file", "file_id": "file_abc123", "mount_path": "/data.csv"},
    {"type": "file", "file_id": "file_ghi789", "mount_path": "/src/main.py"},
]
```

**"The file set is frozen once the session starts."** The session resources API changes it afterward. In Python, `client.beta.sessions.resources.add()` attaches a file to a running session, `client.beta.sessions.resources.list()` reports what is attached, and `client.beta.sessions.resources.delete()` removes an entry. A file forgotten at creation can therefore be supplied later, within the same session.